An instructor is preparing a workshop in which students build a weather-briefing agent with a live status line. One slide sums up the feature behind that line, and the instructor wants the data-retention entry to be accurate rather than a bare yes. The feature is progress updates, the short notes that Claude writes between tool calls on supported models such as `claude-opus-5-6`. They are shown on the Messages API by setting `thinking.display` to `"updates"` and sending the `thinking-display-updates-2026-08-18` beta with each request. Progress updates are in beta and are eligible for zero data retention (ZDR). The eligibility has a qualification: restrictions apply to Covered Models. The slide should carry both parts, "ZDR eligible" and "restrictions apply to Covered Models".